An orchestra's ticketing team splits Claude costs by the `concert` label on chats. Adding a second split by `season` over a whole week brings back a `400` error. In Claude Platform's usage and cost reports (beta, header `analytics-usage-cost-2026-08-24`), grouping by a chat and session tag, `tags.claude_apps[<key>]`, follows the project tag grouping limits with two differences.

First, pairing it with any other tag, a project tag included, triggers the limits for grouping with another dimension. The range can be 3 days at most, and `1h` and `1m` buckets aren't supported. This pair needs the week cut into shorter requests:

```
group_by[]=tags.claude_apps[concert]
group_by[]=tags.claude_project[season]
```

Second, pairing it with `claude_project_id` requires `time_bucket_width` to be `1d` or not set, so an hourly view by concert and project is unavailable.